The file frame carries what an organization's AI security server learns about a claude.ai upload during an Inference hooks file check (a Claude Enterprise beta). Its contents fall into three groups:

- **About the file:** metadata and sensitivity labels, plus the content only if **Send file content** is on.
- **About the member:** ID, email address and group names, each when available.
- **About the context:** the app that the member used, and the conversation ID if that app sends one.

Because several of these items are conditional, a given frame may arrive without them.